**Giving a subagent extra MCP servers or a memory source (Claude Agent SDK)**

When a subagent needs an MCP server beyond those it inherits, you can refer to the server by name or supply its config inline. Both forms go in the `mcpServers` array of the `AgentDefinition`, and they extend the inherited set. Separately, a subagent's memory can come from a user, project or local source, chosen by setting `memory` to `'user'`, `'project'` or `'local'`. Neither field is required. In this Python example, `"my-server"` is a placeholder.

```python
from claude_agent_sdk import AgentDefinition

agent = AgentDefinition(
    description="Researches the codebase.",
    prompt="You summarize what you find.",
    memory="local",
    mcpServers=["my-server"],
)
```